A revenue operations analyst is writing an internal guide for colleagues who will ask Claude about their sales data, and he needs a complete inventory of what the connection offers. The data is in Salesloft, and the Salesloft listing on the Claude marketplace names 14 tools:

- `account_by_id`
- `conversation_by_id`
- `conversation_recording_by_id`
- `conversation_transcript_by_id`
- `current_team`
- `current_user`
- `opportunity_by_id`
- `person_by_id`
- `search_accounts`
- `search_conversations`
- `search_opportunities`
- `search_people`
- `search_users`
- `user_by_id`

For the guide, he can sort them by name. Seven end in `_by_id`, five begin with `search_`, and two begin with `current_`. Together they make up the integration that the listing describes as giving access to live Salesloft data directly inside Claude.